`anthropic-workspace-id` is a required header on every Claude API request made with a Developer API key scoped to the organization. Such a key works in several workspaces, and the header says which one the request uses. Admin API requests follow the opposite rule: they refuse the header, so it must be left out of them.